**Decision guide: which Admin API call fits the task?**

All of the calls below use the Python SDK and start from `client.beta.organization`, the accessor for Anthropic's Admin API, which manages the organization rather than sending messages.

**The person is not in the organization yet.** Invite them by email with a role:

```python
client.beta.organization.invites.create(email="user@example.com", role="developer")
```

**The person is a member, but the role is wrong.** Update the member in place:

```python
client.beta.organization.users.update("user_...", role="developer")
```

**The person should no longer belong to the organization.** Remove the member:

```python
client.beta.organization.users.remove("user_...")
```

**An API key should be switched off, or its label is misleading.** A single method covers both cases. Passing `status="inactive"` deactivates the key, and passing `name` gives it a new name:

```python
client.beta.organization.api_keys.update("apikey_...", status="inactive", name="New Key Name")
```

**You want to see rate limits.** Choose by scope. The organization-level report accepts two optional filters, `model` and `group_type`. The workspace-level report takes the ID of the one workspace you care about:

```python
client.beta.organization.rate_limits.list(model="claude-opus-5-6")
client.beta.organization.workspaces.rate_limits.list("wrkspc_...")
```

Both rate limit lists support pagination, so treat them like other list endpoints and don't assume that one response holds everything.

The ID prefix is a quick check that the right object is going to the right call: `user_...` for members, `apikey_...` for API keys and `wrkspc_...` for workspaces.